Metal is a listing in the Claude marketplace on claude.com, where it appears under the tagline "Access your deal intelligence". Once added to Claude, it lets a user search seven kinds of records that belong to their firm: companies, deals, documents, people, activities, lists and workflows. The marketplace page for Metal carries an "Add to Claude" link.